**Measuring people who never open Claude Code**

*Most of our marketing and support staff on Claude Enterprise only chat, upload files, or use Cowork. Will they show up in per-user analytics?*

Yes. User activity in the Claude Enterprise Analytics API consists of per-user daily metrics that span several products, and Claude Code is only one of them. For chat, it covers conversations, messages, projects, files, and artifacts. For Chat and Cowork unified, which brings Cowork's features into claude.ai chat, it covers chat activity and Cowork sessions. Other Claude products are included in the same user activity data as well.